The earlier deadline wins by default when a self-hosted Claude Managed Agents server, using the `oauth_exchange` supplier, works out how long an exchanged model gateway token lasts. It compares the token endpoint's `expires_in` with the token's own `exp` claim. To ignore the response field and rely on the claim alone, change `inference.credentials.exchange.expiry` (`CMA_INFERENCE__CREDENTIALS__EXCHANGE__EXPIRY`) from its default, `expires_in`, to `jwt_exp`.

```yaml
inference:
  credentials:
    exchange:
      expiry: jwt_exp
```